**After an interrupt, is "the next idle" good enough?**

*In my Claude Managed Agents (beta) client I skip the idle my interrupt triggers and accept whichever follows. A dynamic workflow run had ended shortly before.*

Interrupts have a stricter rule. When a run ended since the last idle that counted, only an idle arriving after your next `user.message` or `user.define_outcome` counts toward the work being done. Until you send one of those, ignore idles for completion purposes.

Waiting for the next idle is the right move for other idles your own request causes. If no run ended in that window, the idle you caused is treated like any other. The usual test still applies to the idle you accept: `stop_reason` `end_turn` and no open run, where a run your interrupt paused is still open.